**Q: I learned that `--append-system-prompt` only works with `-p` in Claude Code. Is that so? And can I load a system prompt from a file?**

The `-p` limit ended with Claude Code 1.0.51 (July 11, 2025), which made `--append-system-prompt` usable in interactive mode as well as with `--print`/`-p`.

The file option is a separate flag. Version 1.0.55 (July 23, 2025) added `--system-prompt-file`, which was introduced to override the system prompt in print mode. The two changes differ in both effect and mode: one extended the append flag to interactive sessions, and the other added an override for print mode.

```bash
claude --append-system-prompt "Answer briefly."
claude -p --system-prompt-file prompt.txt "Summarize this project"
```